**Making the per-case table honest: a before-and-after edit**

On an extra hillclimb results page, a static HTML page that the Claude API eval workflow allows beyond `report.html`, the per-case table puts each variant's score for a case side by side. A variant is one version of the application tried during the hillclimb. This hypothetical draft had four faults.

*Before:* rows appeared in file order with no sorting, the direction of each score change was not indicated, every group mean that rose was printed in bold green, and errored attempts were averaged in as zeros.

*Edit 1: organization.* The table must be sortable or grouped by `tags[0]`, the first tag of each case, with a mean per group. The author chose grouping, so cases sharing a first tag now sit together above their mean.

*Edit 2: direction.* Rises and falls between variants are now marked in each case's row.

*Edit 3: emphasis.* Marking a direction is different from highlighting it. Colour and bold were removed from every change that does not clear noise, and each score gained its interval or the words "within noise" directly beside it.

*Edit 4: failures.* Errored and truncated attempts were taken out of the means and reported as counts next to them. Means are now taken per case over status-ok reps (repetitions that finished with an ok status) and then over cases, the way the report builder does it, so the page agrees with `report.html`. The same pass found a `$0` standing in for a cost that could not be computed and replaced it with "not measured".